**Looking up one project through the Compliance API**

To read the full record of a single project, such as who created it, its custom instructions and how many conversations it holds, send a GET request to the Claude Compliance API with that project's ID at the end of the path:

```bash
curl https://api.anthropic.com/v1/compliance/apps/projects/$PROJECT_ID \
    -H 'anthropic-version: 2026-10-21' \
    -H "Authorization: Bearer $ANTHROPIC_COMPLIANCE_API_KEY"
```

Each call covers exactly one project. The route is `GET /v1/compliance/apps/projects/{project_id}`, and the endpoint's name is "Get project details".